A road-trip planner answers simple questions well, but on multi-city routes it sometimes ends with no final answer. The code runs the lookups Claude requests, sends the results once, and prints whatever comes back. Claude can ask for more tools after it gets tool results, so a single round isn't always enough. A manual tool-calling flow on the Anthropic Java SDK's beta Messages API should keep going for as long as the stop reason is `BetaStopReason.TOOL_USE`.

```java
BetaMessage response = client.beta().messages().create(createParamsBuilder.build());

while (response.stopReason().map(BetaStopReason.TOOL_USE::equals).orElse(false)) {
    // Run the requested tools, then add the response
    // and the tool results to createParamsBuilder.
    response = client.beta().messages().create(createParamsBuilder.build());
}
```

`createParamsBuilder` is the beta `MessageCreateParams.Builder` that accumulates the conversation. Every pass builds it again and sends a fresh request. The `orElse(false)` ends the loop when no stop reason is present.